**Q: I've noticed Zoom's whiteboard scopes often come in a plain form with no suffix. Do the account-management endpoints follow the same pattern?**

They don't, according to the granular OAuth scopes reference in the partner-built Zoom plugin in Anthropic's knowledge-work-plugins repository, which tabulates the permission strings for each Zoom endpoint. In its Whiteboard Export, File, Import, Project and Settings tables, every endpoint lists both an unsuffixed scope and an `:admin` scope, as with `whiteboard:read:export` and `whiteboard:read:export:admin`. The Zoom Account "Accounts" table has no unsuffixed scopes. All of its scopes start with `account:` and end in `:master` or `:admin`, and every endpoint there has a `:master` scope. Some add `:admin`, such as `account:read:settings:admin`, while others, such as `account:write:sub_account:master`, offer `:master` alone.